Bracket access, written `obj[:prop]`, reads a field from a parameter or response object in the Anthropic Ruby SDK. It reaches all fields, even those unknown to the SDK. Ruby's pattern matching, in the form `obj => {prop: prop}`, is a second way to get values out, and it destructures known fields.

```ruby
anthropic = Anthropic::Client.new
message = anthropic.messages.create(
  max_tokens: 1024,
  messages: [{role: "user", content: "Hello, Claude"}],
  model: Anthropic::Model::CLAUDE_OPUS_5_6
)

message => {content: content}
puts(message[:my_undocumented_property])
```